Everything left in the state becomes a destroy target when Terraform runs without one file, and `prevent_destroy` gives no protection at that point. Picture a team tidying up after retiring its own Google Cloud bucket from the Enterprise Frontier Safeguards (EFS) beta: it stops the pipeline, deletes the configuration, and keeps the state. Terraform's next plan destroys whatever remains there. The item that must never be separated from its state is the customer-owned storage setup file.